**Q: We have services on Claude Opus 4.7, 4.6 and 4.1. Which of them gain the bigger context, browser use and self-written status updates by moving to Claude Opus 5.6?**

It varies with the starting model:

- **Context window:** From Claude Opus 4.5 or 4.1, it grows from 200k to 1M tokens, with no beta header.
- **Browser use tool:** From Claude Opus 4.7, 4.6, 4.5 or 4.1, you gain support for this tool, which is for tasks inside webpages.
- **Progress updates:** From Claude Opus 4.6, 4.5 or 4.1, the change is that Claude Opus 5.6 writes its own updates during long agentic tasks.

So your 4.1 service gains all three, the 4.6 service gains browser use and progress updates, and the 4.7 service gains browser use.